Some Messages API code starts the model's reply for it, placing an assistant turn last in `messages` so that the model picks up from there. Requests built that way for Claude Haiku 4.5, Claude Haiku 3.5, or Claude Haiku 3 need restructuring before they go to Claude Haiku 5.5, so that the conversation closes with a user turn. The technique being retired in this step is called assistant prefill.